# `parentSettingsBehavior: "merge"` on Claude Desktop-only machines

`parentSettingsBehavior: "merge"` is a Claude Code managed settings opt-in that concerns parent settings, the settings an app like Claude Desktop passes when it starts Claude Code. In a Claude apps gateway deployment, machines that only run Claude Desktop need it. If the opt-in is missing and an admin source supplies the machine's managed settings, Claude Code can ignore the parent settings that Claude Desktop provides.